A request to remove a channel from Claude Tag, made through the Claude Tag API (beta, Claude Enterprise only), takes a Slack channel out of Claude Tag and usually needs Claude off. While Claude is on, whether by the channel's own setting or an inherited one, the request removes nothing and returns `400` with `slack_channel_enabled`. Turn Claude off on the channel itself, not on its workspace. One exception exists: an organization with a restricted compliance configuration, such as zero data retention, can't turn Claude off through the API, so its request removes the channel even while Claude is on.